An on-call engineer asks for a chart of error counts because something jumped on Tuesday afternoon, shortly after a release. She wants readers to see the connection without hunting for it, and she dislikes charts crowded with notes.

The graphing skill in the claude-tag-data-viz plugin (GitHub repository anthropics/claude-tag-plugins) tells Claude to annotate a chart with what matters. An annotation is a mark or note placed on the plot, and the skill's examples are a deploy line, a threshold, the peak, and the anomaly the user asked about. It also sets a limit: "An annotation the reader did not need is clutter." For her chart, a line at the deploy and a note on the jump she asked about both qualify, while marks that her readers do not need stay off.